A platform engineer at a retail chain is building two scripts for the company's Claude admins. One only reports what employees have asked to connect. The other acts on those asks. He wants to know which permission each script needs.

For the connector endpoints of the Claude Admin API, those permissions are called scopes, and they differ for reads and writes. Reads accept any one of three scopes: `read:connectors`, `read:org_audit`, or `read:compliance_org_data`. Writes need `write:connector_requests`.

His reporting script lists connectors and connector requests, so one of the three read scopes is enough. The second script approves and denies requests, so it needs `write:connector_requests`. The endpoints, announced by Anthropic on December 9, 2026, are in beta on Enterprise plans and don't include HIPAA organizations.